After hours, a language-school booking site shows non-English visitors a contact form, because its help bot was built for English only. The developer has estimated a separate bot for each new market and found the total too large.

One Claude-based customer support chatbot can serve customers in many languages, so a single build replaces the set. Multilingual support is always on in the Messages API and available on every model. When the visitor picks a language, the site interpolates that choice into the system prompt, which is more reliable than letting Claude infer it. This Python SDK example uses Claude Sonnet 5.6:

```python
client = anthropic.Anthropic()
language = "Italian"  # the visitor's choice

message = client.messages.create(
    model="claude-sonnet-5-6",
    max_tokens=1024,
    system=f"Always respond in {language}, regardless of the language the user writes in.",
    messages=[{"role": "user", "content": "Can I move my class to Friday?"}],
)

print(message.content)
```

The team should test each language it offers.